All production traffic for an event-ticketing support bot goes through Claude Platform on AWS. While bringing venue operators onto Anthropic's safeguards, a developer reaches a point that calls for a list from Anthropic and can't tell which account to fetch it from.

The file is the eligibility list, used when onboarding customers to Enterprise Frontier Safeguards (EFS). A company on Claude Platform on AWS or Claude Models on Google Cloud (Anthropic managed) has two ways to get it.

One is an API download made from a Claude Platform organization. That organization has to meet two conditions: it is approved to offer EFS, and it has accepted the EFS terms. The other is to have the Anthropic account team send the file. If the ticketing company has no Claude Platform organization that satisfies both conditions, the developer asks the account team for the list.